**If we sign up for one of Anthropic's data handling arrangements, is the whole Claude API covered in one go?**

No, coverage is decided feature by feature. Anthropic publishes a feature eligibility table showing which API features fall under each arrangement, so check every feature your application calls against it.

There are three arrangements for the Claude API:

- Legacy zero data retention (Legacy ZDR)
- HIPAA readiness
- Enterprise Frontier Safeguards (EFS ZDR), which is in beta

Sharing an endpoint with a covered feature is not enough. Code execution, for example, runs through `/v1/messages` but is marked "No" for Legacy ZDR and is therefore not covered by it. Outside these arrangements, Anthropic's standard commercial and consumer data retention policies describe how data is kept.